Averaged pull requests merged for everyone in R&D can serve as a speed number, and downtime from breaking code changes can serve as the matching quality number. Anthropic's "The path to an AI-native SDLC", published December 17, 2026, reports that pairing when it advises teams to choose one measurable goal of each kind. The company it says used those two metrics was Intercom.